Making a second copy of a design or slide deck in Claude Desktop on third-party (3P) starts with opening the item, followed by a click on its name and then on **Duplicate**. An open item also offers **Export**. Removal doesn't require opening anything, since a right-click on the list entry shows **Delete**. That list, which contains every design and deck the user has, is found in the sidebar under **Artifacts**.